**Q: Where exactly does a mid-conversation system message go in `messages`? Can it follow Claude's reply?**

On Claude API models that accept `role: "system"` messages, the message belongs after the newest user message. That holds even when the newest user message carries tool results, so in a tool loop you can add the system message right after returning them.

It can't follow Claude's reply directly. If an assistant turn is currently the last entry, hold the instruction until the next user message has been added, and then append the system message after it. Placement is enforced: a request that violates the placement rules for system messages is rejected with a 400 error.